**Three pasted duplicates of the same agent**

An auction house catalogs estate lots with a Managed Agents agent. So that the agent could share out large lots, a developer pasted its Terraform definition three times under other names and listed the duplicates as helpers. Every prompt edit now has to be made in four places.

The Anthropic Terraform provider has an entry for this purpose: `{ self = {} }` in a `predefined_agents` list lets the agent delegate to copies of itself. On the cataloger's `anthropic_beta_agent` resource:

```hcl
multiagent = {
  multiagent_20261001 = {
    subagents = { enabled = { predefined_agents = [{ self = {} }] } }
  }
}
```

The `multiagent` argument takes an object whose one key is a dated type name, here `multiagent_20261001`. Inside it, `subagents.enabled.predefined_agents` lists the agents that the agent can delegate to.